Scheduled tasks created in Cowork are outside the reach of the Compliance API when they belong to a classic project, the claude.ai project type that bundles chats. Delete project removes the project and leaves these tasks in place, and no other Compliance API endpoint deletes them. In a Claude Enterprise organization, removal is done by the user who owns the task, who can delete it in claude.ai.